**Q: We lost a while tracking down a weird project-specific trap, and I'd hate for the next Claude session to go through the same hunt. Where does that kind of thing get written down?**

In CLAUDE.md, as a gotcha. The update guidelines of the claude-md-improver skill, in Anthropic's CLAUDE.md Management plugin, recommend adding "Gotchas and Non-Obvious Patterns" because doing so "Prevents repeating debugging sessions." Their illustrative example is a short Gotchas section:

```markdown
## Gotchas

- Tests must run sequentially (`--runInBand`) due to shared DB state
- `yarn.lock` is authoritative; delete `node_modules` if deps mismatch
```

The first line pairs the rule, running tests sequentially with `--runInBand`, with its cause, shared database state. These entries show the style and are not requirements for every project.